Exercise 2 of the ramp onboarding skill, part of Anthropic's legal-clinic plugin (anthropics/claude-for-legal), is a practice draft. Using the intake from a fake client, the student runs:

```
/draft eviction-answer
```

The student reads the first draft and says what is right, what is wrong, and what they would change before showing it to the professor. The skill states the point this way: the draft is competent but not final, and the student learns to read critically, not accept.